**Q: I'd love to use Claude Code without a terminal or an IDE, ideally with several things going at once. Is there a normal app for that?**

There is: the Claude desktop app, a standalone app that includes Claude Code and runs it outside your IDE or terminal. In it you can review diffs visually, run multiple sessions side by side, schedule recurring tasks, and start cloud sessions.

After you download and install the app, open Claude, sign in, and click the **Code** tab to start coding. The desktop app works with a Claude subscription. It's offered for macOS and Windows, and on Ubuntu or Debian it is in beta.